The end of 2026 was the planned date for a program serving 15,000 women preparing for India's grade 10 exam to move fully onto a Claude-powered assessment pipeline. That program is Second Chance, run by the education nonprofit Pratham, and the pipeline belongs to Pratham's Anytime Testing Machine. Apart from that migration, the Claude-powered system had finished over 1,500 student assessments in 20 schools, with plans to reach hundreds of thousands of students across India.